**Inside the approval callback, how can I tell which site Claude is on and what it's about to do?**

Read the `BetaConfirmContext` argument that the beta browser toolset passes to `confirm`. It carries `member` (the name of the action), `input` (the call's input) and the page URL, spelled `tab_url` in Python and `tabURL` in TypeScript. The URL may be absent, so handle that case.

```python
from anthropic.tools.browser import BetaConfirmContext

# inside confirm(context)
name = context.member
data = context.input.to_dict()
page = context.tab_url  # may be None
```

```typescript
import type { BetaConfirmContext } from "@anthropic-ai/sdk/helpers/beta/toolsets";

// inside confirm(ctx)
const name = ctx.member;
const data = ctx.input;
const page = ctx.tabURL; // may be undefined
```

Python converts the input with `.to_dict()`. Before showing the URL or input to a person, escape every character outside printable ASCII.